**Can someone summarize the data-handling status of Claude's OpenTelemetry API tracing? A teammate told me ZDR and HIPAA eligibility always come as a pair.**

They differ for this feature. OpenTelemetry API tracing on Claude Platform is eligible for zero data retention (ZDR), with restrictions that apply to Covered Models. It is not eligible for HIPAA, although HIPAA organizations can export metadata.

Two further points limit the ZDR status. A span has the same ZDR eligibility as the feature that produced it, and Claude Managed Agents isn't eligible. Delivery also moves the data out of Anthropic: once spans reach the observability service that you chose, that service holds them under its own retention and access controls.